Say an app using the Claude API omits the effort level on one turn and sends the default value on the next. The API treats those two as equal. Moving to a different level is a real change, and it can invalidate the cached messages and, on some models, the cached tools and system prompt too. Thinking blocks on models with preserved thinking remain valid through the change. The field involved is `output_config.effort`.